"A CSV with a numeric `price` column per SKU" states the format, the column, its type and its coverage, so it can be checked on its own. "A good report" gives a grader nothing comparable to test. The difference matters in Claude Managed Agents when a job produces one deliverable and the harness grades and reworks it. Criteria of the first kind, explicit and gradeable independently of one another, are what belongs in an outcome's rubric.